Stakeholders without access to Claude's analytics dashboard can still see a usage chart if someone sends them an exported file. The person who asked the question gets that file by hovering over the chart Claude returned and clicking to download it. This export option is part of analytics chat, which organizations on the Enterprise plan use to ask Claude about their usage.